"Claude Code Best Practices: Power User Insights from Lightspeed Portfolio Companies" covers four topics, according to Anthropic's description of this on-demand webinar:

1. Advanced Claude Code techniques, meaning real implementations of subagents, hooks and multi-agent workflows from power users.
2. ROI (return on investment) and workflow transformation, with quantified productivity gains and before/after development process comparisons.
3. Scaling adoption strategies, which concern how senior engineers transition teams from individual contributor workflows to AI supervision.
4. Best practices from the field, drawn from companies spending $10k+/year on Claude Code.